**I'm rebuilding conversations from Claude Code's OTel events. One API response seems to map to several transcript lines, so which one does `message.uuid` on the assistant response event point to?**

Claude Code persists an API response as one transcript entry per content block, and `message.uuid` on `claude_code.assistant_response` names one of those entries. For a text reply (no `tool_use_id`), it is the last entry, which is the one the next turn's `parentUuid` chains from. For an event with a `tool_use_id`, meaning a message Claude sent by calling a tool (Claude Code v2.1.332 or later), it is the entry that holds the tool call.

Transcripts are the `~/.claude/projects/*/*.jsonl` files. Their format is internal and changes between versions, so such a join can break on any release.